Two checks come before running Terraform against Claude Managed Agents on Amazon Bedrock, which the beta Anthropic Terraform provider targets through `platform = "bedrock"`. The first is the identity, which should be an IAM role and not an IAM user. The second is the environment, where one leftover variable halts the provider until it is unset. That variable is `AWS_BEARER_TOKEN_BEDROCK`.